**Open-ended rules in tres-rollup-rules**

tres-rollup-rules, the rollup skill in the TRES Finance plugin for Claude Code, prefers to create open-ended rules. A TRES Finance rollup rule that has no start or end date defaults to "from the beginning of time, indefinitely", so it keeps catching matching transactions going forward. The skill sets `startDate` and `endDate` only in one case: when the user explicitly wants the rule bounded.